Forward proxy support in a Claude Enterprise MCP tunnel applies to two parts of the tunnel stack: the setup component and the tunnel client. Both can make their connections to Anthropic through the HTTP forward proxy that your network runs, and this works even when that proxy intercepts TLS. The stack also has a proxy of its own, named `mcp-proxy`, which is a different component from your network's forward proxy.